Peak harvest is a poor week for upgrades, so a vineyard cooperative's developer wants the Helm install behind its grape-intake tool left on its current chart. The install is an MCP tunnel in Claude Enterprise with the custom name `intake-link`, and setup just failed with:

```text
this release runs chart 2.x, and this is chart 3.x
```

Staying on chart 2 takes two things. First, use the chart address that contains `mcp-tunnel`. This holds whatever the install is called, so `intake-link` does not replace it in the address. The address with `tunnel` belongs to chart 3. Second, leave `tunnel.connectTokenSecret` out of the values.

When the season ends and the cooperative wants chart 3, the route is the "Upgrading from research preview" procedure with a new `values.yaml`.